A QA tester at a game studio is tracing a bug in an in-house add-on that the writers use with Claude. He needs the release history to see what was uploaded in which order, and then the record of one particular release.

Two read calls in the Claude API's beta Organization endpoints serve him:

```
GET /v1/organizations/plugins/{plugin_id}/versions
GET /v1/organizations/plugins/{plugin_id}/versions/{version}
```

List Plugin Versions, the first call, returns a Plugin's versions with the newest first. Get Plugin Version, the second, retrieves a single version, which can be one identified by its ID or the Plugin's newest version. He can read down the list until he reaches the release he suspects, then fetch that one by its ID.